**Q: Can I save time on root-cause triage by skimming a sample of failed test cases myself? Our Claude app's eval score has stopped moving.**

A: The `/claude-api hillclimb` workflow handles this differently on three counts. The triage looks at the train split (the cases read while iterating), not the test split. It covers every remaining failure in that split, so a sample isn't enough. And the work goes to a freshly spawned analyzer subagent, isolated in the same way as the analyzer used in ordinary rounds. That subagent reads each transcript far enough to tell which cause applies and puts the failure in a bucket: artifact gap, grader disagreement, harness/infra, structural, or variance. It can stop reading a transcript once the cause is clear.